**Reporting account scores and RoomieAI research from Common Room**

When Claude describes how an account scores in Common Room, its instruction is to give the raw number or percentile, never a label. Those values come from the Organization property `leadScores`, which has an entry for every configured score:

```
{scoreId, score, percentile}
```

To find the primary account summary among RoomieAI's research answers, Claude looks in `researchResults` for the answer marked by `isPrimaryPrompt`; every answer there is also identified by a `promptName`. Both rules appear in the `account-research` skill of the Common Room plugin.